**Save old task files before granting access**

Mei-Lin manages Claude accounts for an organization with HIPAA compliance enabled. Three economists want to point Claude at a department server, and they have months of drafts sitting in folders from old Cowork tasks.

To add an SSH machine for Claude Science in a HIPAA organization, members need access to Claude Code, which these three don't have yet. The order of steps matters. Before giving them access, Mei-Lin asks them to copy any work they need out of their Cowork task folders. Once they have Claude Code access, their computers can, by default, permanently delete Cowork tasks that have been inactive for more than 30 days.

She also reminds them that Claude Science isn't covered under the Business Associate Agreement (BAA), including code run over SSH, so protected health information (PHI) must be kept out.